**Q: Ruby question: can I let Claude's tool runner finish and then look through everything it produced, without `each_message`?**

Yes, with `runner.run_until_finished`. In the Claude Ruby SDK, the tool runner (beta) executes the tools Claude calls and sends back their results, and this method returns all messages from the run. `GetWeather` and `CalculateSum` below are `Anthropic::BaseTool` subclasses:

```ruby
client = Anthropic::Client.new
runner = client.beta.messages.tool_runner(
  model: Anthropic::Model::CLAUDE_OPUS_5_6,
  max_tokens: 1024,
  tools: [GetWeather.new, CalculateSum.new],
  messages: [{role: "user", content: "What's 15 + 27?"}]
)

all_messages = runner.run_until_finished
all_messages.each { |msg| puts msg.content }
```

Take care when porting code from other languages. Python's `until_done()` and PHP's `runUntilDone()` return only the final message, while Ruby's method gives you a collection, so read `content` from each message in it.